**Styling of the two revenue charts in the initiating-coverage skill**

The revenue-by-product and revenue-by-geography charts in Task 4 of the initiating-coverage skill (equity-research plugin, Anthropic's `anthropics/financial-services` repository) follow one style. Their four series use the colors #1f77b4, #ff7f0e, #2ca02c and #d62728. The legend has no frame and sits at upper left. A dashed y-axis grid with `alpha=0.3` is drawn behind the data, and the top and right spines (the border lines of the plot area) are hidden.

```python
ax.legend(loc='upper left', frameon=False, fontsize=10)

ax.grid(axis='y', alpha=0.3, linestyle='--')
ax.set_axisbelow(True)

ax.spines['top'].set_visible(False)
ax.spines['right'].set_visible(False)
```